**Sharing one credential with PR Steward, not the rest**

Imagine that PR Steward, while fixing a pull request, needs only a private package registry login, but that login sits alongside several other credentials. Enabling the group would expose all of them to PR Steward, which works unattended and reads pull request text from other people. To hand over just the one, make a new Claude Tag bundle containing only the registry login. Then enable the **PR Steward** switch on this smaller bundle in place of the larger one.